**I added an MCP server on the Connectors page and I'm looking for the "test connection" button before I email the whole company. Where is it?**

There isn't one. The Enterprise Admin Console has no connection test for MCP servers, so you have to try the server the way your users will. Sign in to Claude Desktop as a member of the organization, then sign in to the managed MCP server itself. Do this for each server before you announce it. If the **OAuth** setting you chose doesn't match the server, for example **Auto-register (dynamic client registration)** for an identity provider that requires a client you register, the sign-in fails.